**A file that Clinical Trial Forecast runs never write**

The words "may not exist" appear in the integrator prompt of Clinical Trial Forecast, the skill in the anthropics/life-sciences repository that estimates a registered clinical trial's probability of success. They describe a Markdown file under `topics/`. In this skill's runs that file is not produced, so a helper agent following the prompt will not find it among the run's outputs. The file in question is `topics/<section>/SECTION.md`.